**stdout and stderr for the bash tool: one stream or two?**

One. When your application runs a command for the Claude API's bash tool, it returns stdout and stderr together in the `tool_result` block, the block that carries output back to Claude. In Python, you merge them when starting the persistent shell by passing `stderr=subprocess.STDOUT` to `subprocess.Popen`:

```python
import subprocess

process = subprocess.Popen(
    ["/bin/bash"],
    stdin=subprocess.PIPE,
    stdout=subprocess.PIPE,
    stderr=subprocess.STDOUT,
    text=True,
)
```

That setting interleaves errors with regular output, in order. An error message therefore shows up at the point where it occurred, and you collect everything by reading `process.stdout` alone.